Users tell Ravi that one tool on his Model Context Protocol (MCP) server works in some client apps and is refused by another. He has been installing clients one by one to find out which part of the tool's schema is responsible.

The MCP Inspector's TUI client, the Inspector's terminal interface, flags such portability problems in its tool list. Ravi connects with `c`, opens the Tools tab with `t`, and looks for two markers:

- A red `!` marks a schema construct that a shipping client refuses.
- A yellow `?` marks a construct that is handled unevenly.

The details pane for a flagged tool lists each finding together with a suggested fix. Ravi starts with the red `!` findings, since those match his users' symptom, and then reviews the yellow `?` ones.